**Our managed Kubernetes cluster hands out Service IPs from an unusual range. Does that matter for MCP tunnel routes pointing at in-cluster Services?**

It can. Some managed distributions allocate the Service CIDR, the address range used for Kubernetes Services, outside the standard private ranges, and MCP tunnels on Claude Platform (research preview) perform upstream IP validation. When your `gateway.config.routes` target in-cluster Services on a cluster like that, add `gateway.config.upstream.allowed_ips` to the `values.yaml` for Anthropic's Helm chart. The advice holds both with programmatic access and with manual provisioning. Fields under `gateway.config.*` pass through to the proxy configuration file, so the setting reaches the proxy from there.